**Does reading from the Claude prompt cache extend its life, or do I need to pay for another write?**

*I'm new to prompt caching on the Claude API. Once my cached system prompt is written, does it die on a fixed clock even if I keep using it?*

No. Each cache read, meaning a request that hits the cached prefix, refreshes that entry's expiry timer. The refresh adds no charge on top of the read itself. This is true for both time-to-live (TTL) settings:

```json
"cache_control": {"type": "ephemeral"}              // 5-minute TTL (default)
"cache_control": {"type": "ephemeral", "ttl": "1h"} // 1-hour TTL
```

So the TTL behaves as an idle timeout. An entry that keeps getting read before it expires stays alive, and you don't pay the write price again for it.